A technical writer keeps the product's code checked out in a folder next to her documentation project. She asks Claude Code to look through the product repository's history so she can describe recent changes, and each read-only git command stops for approval even though nothing is being modified.

This is a change in Claude Code 2.1.325: read-only git commands now ask first when they run in a repository that is neither the project's own nor one the user has trusted. Listing the folder under the `additionalDirectories` setting does not remove the prompts. The repository has to be named with the `--add-dir` flag when Claude Code starts:

```bash
claude --add-dir ../product-repo
```

With the repository named this way, read-only git commands in it run without prompts.